Prompts written in a language other than English may lead to results that are inconsistent or erroneous, one Claude marketplace plugin listing cautions. The listing's accompanying statement is that "AI Assistant is currently supported in English only." This language notice appears on the page for the Adobe CX Enterprise Coworker plugin.